A help desk lead starts the week with a pile of chores in her company's Delinea setup: new hires to add, teams to regroup, permissions to adjust, a queue of people asking for access, and a report that her manager wants. She wonders how much of it can be done from Claude.

The Claude marketplace listing for the Delinea Secret Server plugin covers these kinds of tasks. It says the plugin can "run SQL reports, and manage folders, users, groups, roles and access requests." SQL reports are reports built on database queries, which fits the manager's request. The five things the listing says it manages are folders, users, groups, roles and access requests, which match her new hires, team changes, permissions and request queue. The plugin works with Delinea Secret Server and the Delinea Platform from Claude.